**Display pixel (1280, 720) from Claude's point of view**

To hit pixel `(1280, 720)` on a 2560x1440 desktop, a call carries the point `[640, 360]`, provided the driver returns 1280x720 images. The mapping holds because the images keep the display's proportions and never change dimensions during the session. A driver built on `BetaAbstractComputerToolset20260801`, in beta in the Python and TypeScript SDKs, can record that fixed value in a constant such as `SCREENSHOT_SIZE`.

```typescript
const SCREENSHOT_SIZE = { width: 1280, height: 720 }; // the size of every full screenshot
const DISPLAY_SIZE = { width: 2560, height: 1440 };
```